The privilege-log-review skill in Anthropic's claude-for-legal litigation-legal plugin places a gate before the privilege log is served on the opposing party or documents are designated under a protective order (Confidential, Highly Confidential, AEO). At that point it tells Claude to read the user's role under `## Who's using this` in `~/.claude/plugins/config/claude-for-legal/litigation-legal/CLAUDE.md` and not to treat the log as service-ready without an explicit yes. First-pass review, sorting and flagging do not require the gate; service and designation do.